The alert text in a ferry operator's scheduling tool reads "Too many attempts, job stopped." It fires whenever a session goes idle with the stop reason `retries_exhausted`, and both halves of the message can be wrong.

In Claude Managed Agents (beta), `retries_exhausted` means that the agent's turn failed on an error. It covers two cases: an error whose retries ran out, and an error that can't be retried at all, such as a billing failure. The name alone doesn't say which. The `session.error` event that came before the idle is where to look for the cause.

The job may not have stopped either. If the agent started a workflow run (the background execution of a program it wrote to run many agents), that run might still be running when this idle arrives. It stays open until its `workflow_run.status_ended` event.